Which settings define a code reviewer, and which describe one review? In Claude Managed Agents (beta) with the TypeScript SDK, the model (`model: "claude-opus-5-6"`), the role (`system: "You are a senior code reviewer."`) and the `tools` define the reviewer, so they go to `client.beta.agents.create`. That agent is created once and its ID is stored. One review is described by `environment_id`, `async_tools: { type: "enabled" }`, `title: "Code review session"` and `resources`, which go to `client.beta.sessions.create`. The session links to the existing agent through `agent: { type: "agent", id: agent.id, version: agent.version }`.